**How the launch-your-agent interview is run**

The founder interview in launch-your-agent, a Claude Code skill for building on Claude Managed Agents, consists of eight question clusters that are run iteratively and never as a form. It opens lightly, with a couple of warm sentences and 2–3 archetype examples, and then moves to Q1, leaving out any boundaries block or process talk. The skill tells Claude to ask only what remains open, to offer concrete options through AskUserQuestion when the possible answers can be listed, and to limit open-ended questions to one per turn.